**Q: Odd question: could the older Claude Opus 4.7 act as advisor while Opus 4.8 does the work? And what about a Sonnet?**

Both can work. The advisor tool (beta) lets an executor model consult an advisor model mid-generation, and Claude Opus 4.8 and Claude Opus 4.7 have identical lists as executors. Each accepts Opus 4.8 (`claude-opus-4-8`) and Opus 4.7 (`claude-opus-4-7`), so they can advise one another. Among Sonnet models, only Sonnet 5.6 and Sonnet 5.5 qualify. The remaining options are Mythos and Fable 5.2, 5.1 and 5, along with Opus 5.6, Opus 5.5 and Opus 5, for thirteen in total.

Don't go further down the range. Claude Sonnet 5, Claude Haiku 5.5 and Claude Opus 4.6 aren't accepted, and an invalid pair returns a `400 invalid_request_error`.